**Q: With the cloud review in Claude Code, can I tell it what I'm worried about, or does it only accept a branch?**

You can do either. After `/code-review ultra`, Claude Code reads a single word as a base branch or PR number. Longer text that doesn't name a branch or PR becomes a note attached to the review:

```text
/code-review ultra develop
/code-review ultra check my auth changes
```

The first line compares against `develop` as the base. The second reviews your current branch, and Claude relates the findings to your note. This cloud review, ultrareview, requires authentication with a claude.ai account, among other requirements. On Amazon Bedrock, Google Cloud's Agent Platform or Microsoft Foundry, Claude Code runs a local review instead.